**How to give one command its own network allow list in Anthropic Sandbox Runtime (srt)**

srt is a beta research preview for restricting a process's filesystem and network access, and its APIs may evolve. Its package, `@anthropic-ai/sandbox-runtime`, exports `SandboxManager`, the main sandbox manager, and `SandboxViolationStore` for violation tracking. It also exports the types `SandboxRuntimeConfig`, `NetworkConfig`, `FilesystemConfig`, `IgnoreViolationsConfig`, `SandboxAskCallback`, `FsReadRestrictionConfig`, `FsWriteRestrictionConfig` and `NetworkRestrictionConfig`.

1. Create an unguessable `commandId`. The sandboxed client presents it through the proxy username, and nothing else ties a connection to its list. Use at least 128 bits of randomness. A counter, a timestamp or anything derived from the command will not do.
2. Use ASCII. A list under a non-ASCII id whose encoded form exceeds the 255-byte proxy username registers and then never applies. Only the first 100 characters of the id count, as with every attribution key.
3. Register just before spawning, and unregister when the child exits or never started.

```typescript
import { randomBytes } from 'node:crypto'

const commandId = randomBytes(16).toString('base64url')
const wrapped = await SandboxManager.wrapWithSandbox(
  command,
  undefined,
  undefined,
  undefined,
  { commandId },
)

SandboxManager.registerCommandNetworkLists(commandId, {
  allowedDomains: ['registry.example.org', '*.cdn.example.org:443'],
})
const child = spawn(wrapped, { shell: true })
const unregister = () => SandboxManager.unregisterCommandNetworkLists(commandId)
child.once('exit', unregister)
child.once('error', unregister) // the child never started
```

Step 3 matters because a sandboxed process that presents another live invocation's id receives that invocation's allows. The feature provides attribution and does not separate concurrent commands of one session, so a registration left behind lengthens the time in which its id is worth presenting.

The configured policy still comes first: a `network.deniedDomains` match beats any per-command entry, and under `network.strictAllowlist` the list is ignored entirely.